"Nothing was changed" appears in the error when the Terraform setup for an Enterprise Frontier Safeguards (EFS) customer-held S3 bucket catches either of two mismatches. A provider region that differs from the `region` variable trips a precondition on `aws_s3_bucket.retention`. An `organization_id` or `user_profile_id` that differs from what the directory kept from an earlier apply trips a precondition on `aws_s3_bucket_policy.retention`, since new ids would rename the roles. Both checks live in `customer-bucket-setup.tf`. Do not deploy the copy that Anthropic publishes for reading; deploy the one that the Claude Console provides.